**Error codes of Revoke API Key**

`api_key_requester_unconfirmed` and `sandbox_egress_restricted` are the two error codes specific to the Claude API's Revoke API Key endpoint, `POST /v1/organizations/api_keys/{api_key_id}/revoke`, which turns an API key off for good. Each of them comes with HTTP status 403. Like any method, the endpoint can also return the Claude API's general HTTP errors in addition to these two codes.